A team that wants an engineer to sign off on every file write by a Claude Managed Agents agent cannot rely on server evaluation for it. Under `auto`, the server executes whatever it deems safe with no person looking first, and the result may be impossible to undo. Required review calls for `always_ask` on that tool, set in its `configs` entry:

```json
{ "name": "write", "permission_policy": { "type": "always_ask" } }
```

Each such call then pauses until your client answers with a `user.tool_confirmation` event.